`anthropic.beta.messages.tool_runner` is the tool runner of the Anthropic Ruby SDK, located under the `beta` namespace. It automatically handles the tool execution loop, so the tools Claude calls are run for you. The `tools` array holds instances of `Anthropic::BaseTool` subclasses, and `each_message` yields the messages. Here `Calculator` stands for such a subclass, defined earlier in your code.

```ruby
anthropic = Anthropic::Client.new
anthropic.beta.messages.tool_runner(
  model: Anthropic::Model::CLAUDE_OPUS_5_6,
  max_tokens: 1024,
  messages: [{role: "user", content: "What's 15 * 7?"}],
  tools: [Calculator.new]
).each_message { |message| puts message.content }
```